**Q: I assumed Anthropic builds and runs the CourtListener plugin, since it appears in the Claude marketplace. Is that correct?**

That assumption is mistaken. The CourtListener plugin for Claude is built and operated by Free Law Project. The marketplace listing describes Free Law Project as "a 501(c)(3) nonprofit dedicated to making the law broadly accessible." The same organization is behind CourtListener itself, the legal research platform that the plugin connects Claude to, with its millions of U.S. court opinions, PACER dockets, judge profiles, oral arguments and citation data.